Normalizing data for highly variable gene selection and giving scvi raw counts are compatible as long as the counts are saved first. The line `adata.layers["counts"] = adata.X.copy()` stores them in their own AnnData layer, which scvi then reads. Doing this ahead of any normalization is marked as critical in the data preparation reference that belongs to the scvi-tools skill of Anthropic's Bio-Research plugin.